Partway through a chat in the Claude apps, a person using Claude Sonnet 5.6 or Sonnet 5.5 may see a notice of a model change and a reply labeled with a different Sonnet model. The conversation is the same one, but a flagged request was run again on that other model. Later messages keep going to it, because the model picker remains set there until the chat ends or the person changes it. The notice and label accompany switches in the main conversation. This behavior is automatic model switching, also called a fallback.